**Live chat sessions on Claude Opus 4.6, need to put the thinking budget back. Does timing matter?**

It does. Restore the budget between turns. The same timing applies on Claude Sonnet 4.6, the other model that can return from adaptive thinking to extended thinking (`thinking.type` set to `"enabled"`, with a fixed `budget_tokens` value).

Plan for one side effect: the request after the change misses the prompt cache, since the thinking settings are part of the cached prompt.

Keep in mind that extended thinking is deprecated on Claude Opus 4.6 and Claude Sonnet 4.6. Claude 4.7 and later models don't allow this rollback at any point, because they return a 400 error for `"enabled"`.